**Q: Which tools does Redacta expose?**

The Redacta plugin on the Claude marketplace provides three tools: `redact`, `reinstate` and `self_check`. Redacta's listing gives these tools by name without describing their inputs or outputs. The plugin as a whole pseudonymises text, meaning that it replaces patient identifiers and personally identifiable information, such as NHS numbers, names, dates of birth and payment cards, with labelled tokens. It can also restore the originals, since the listing describes the process as fully reversible via a token map. According to the same listing, all processing happens locally in the server process, with no network calls and nothing stored.